**C# here. I'd love to collapse "make workspace, then attach bucket" into one call. Doable?**

Yes. With Enterprise Frontier Safeguards (EFS, in beta), put the settings you would send in an attach request into the Admin API Create Workspace request. The field is `inference_data_privacy`, spelled `InferenceDataPrivacy` in C# and Go and `inferenceDataPrivacy` in Java and PHP. The workspace is created with your customer-owned bucket attached and uses EFS, even if your organization has Legacy Zero Data Retention (ZDR).

Two cautions apply. The attach still doesn't take effect right away, so confirm it with test requests before sending real traffic. And if the request returns `workspace_created_incomplete`, the workspace exists, so don't send the request again.